# The durations behind Security posture ingestion

Several time spans govern how an integration reads Security posture activities (records of attestation changes on security controls) from the Claude Compliance API Activity Feed. Taken from shortest to longest, they explain the design.

**1 minute** is the feed's usual indexing lag. Security posture activities are not bound by it. Any of them can become queryable later while keeping an older `created_at`, and a reader that only advances a cursor or `created_at.gte` will never see it.

**4 hours** is the look-back window of the frequent run. Outages of the frequent run that last longer leave a gap for the daily re-read to fill.

**1 day** is the cadence of the daily re-read. The integration records the start time of each one that completes. When the latest record is older than a day, the next re-read measures its window from that record.

**14 days** is how late, relative to `created_at`, an activity can become queryable and still be caught by the daily re-read.

**15 days** is the daily window. After a lapse, `created_at.gte` is 15 days before the latest recorded start.

**16 days** controls cleanup. Overlapping runs force deduplication on `id`, and an ID is removable only if it was stored more than 16 days before the latest recorded start. With a start of `2026-12-01T02:00:00Z` on record, only IDs stored before `2026-11-15T02:00:00Z` may go.

**6 years** is the feed's retention. With no start recorded, set `created_at.gte` as early as needed. Results still begin only where the feed started recording these activities for the organization.